`extractStatus(subject)` and `extractCarrier(from)` are TypeScript helpers in the Package Tracking Watcher, a listener script in the Claude Agent SDK email agent demo. The first tests the lowercased subject against four phrases in order and falls back to "updated". The second maps the sender domain to UPS, FedEx, USPS or Amazon, and returns `null` for anything else.

```typescript
function extractStatus(subject: string): string {
  const lower = subject.toLowerCase();
  if (lower.includes("delivered")) return "delivered";
  if (lower.includes("out for delivery")) return "out for delivery";
  if (lower.includes("shipped")) return "shipped";
  if (lower.includes("label created")) return "label created";
  return "updated";
}
```